An SDK maintainer wants to know who owns the dates for the coming Model Context Protocol (MCP) release, and whether that person could also wave through a proposal she depends on.

SEP-3398, the MCP release cycle proposal accepted 2026-10-14, answers both. Each release has two release managers. The primary is accountable for the release calendar, review scheduling, scope tracking, freeze coordination, SDK readiness, publication and communication, so calendar and readiness questions belong there. The secondary takes part in that work, maintains the review queue and handoff notes together with the primary, and learns the release procedures.

Approval is a different matter. Release managers coordinate and escalate decisions, but the authority to accept a SEP or grant an exception stays with the roles that SEP-3398 specifies. A manager can escalate her request, and the decision rests with those roles.